A property-management company runs a maintenance-dispatch agent on Claude Managed Agents. Long ago someone configured it for quicker responses, and now the agent is being moved to Claude Fable 5.2. The developer plans to change the model name and leave the rest.

One more setting has to go. If the agent's `model` object has `speed: "fast"`, which requests fast mode, remove it when moving to Claude Fable 5.2 or Claude Mythos 5.2. Both models support fast mode in Messages API requests, but in Claude Managed Agents the setting must be taken out.

The company's other services need a check as well. The "Availability of fast mode" list shows where fast mode is offered. If it doesn't list the model that a service is moving to, delete `speed: "fast"` from that service's requests.